A support lead at a small software company wants to know who gets to call an outage finished once an AI is helping in the incident channel. In Anthropic's On-Call Kit (GitHub repository anthropics/oncall-kit, an unmaintained reference implementation), the answer is always a person. Open incidents move through four states: active, stale, mitigated and resolved. An incident becomes active when a human declares it, and mitigated when a human ships a fix. While it is mitigated, Claude watches the metrics land, and if the symptom comes back the incident returns to active. Resolved can be reached three ways: a human closes an active incident, a human closes a stale one, or a human confirms that a mitigated one is done. Only a human marks anything resolved, so the lead can trust that a closed incident was closed by someone on the team.